The Leadfeeder connector for Claude is pitched in its marketplace listing with this line: "Start from the demand your website already creates, not a cold database." The claim rests on what Leadfeeder says it does, which is to show the companies visiting a user's website and how well they fit the user's ideal customer. In Leadfeeder's framing, those visiting companies are the starting point for work done through Claude.